**Hour after hour my deployment logs `session_creation_rejected_error`. Which setting do I change?**

Turn off async tools on the deployment. In Claude Managed Agents scheduled deployments (beta, header `managed-agents-2026-04-01`), `async_tools: {type: "enabled"}` gives each run's session async tools, which change how a client answers calls. A run that can't have them fails with `session_creation_rejected_error`. When runs keep failing that way, update the deployment with:

```json
"async_tools": {"type": "disabled"}
```

The failures keep piling up because this error does not pause the deployment, unlike errors such as `environment_archived_error` or `vault_not_found_error`. The schedule goes on firing, and there is nothing to unpause after your update. To check the change without waiting for the next hour, start a session immediately with `client.beta.deployments.run(id)`.